**Verification Portal prompts that skip an organization**

The Verification Portal's setup prompts for Enterprise Frontier Safeguards (EFS, beta) on Claude Platform may not offer a link for every organization that a company needs. When such an offer is absent and the prompts also give no reason, contact Anthropic support. The gap matters because an organization can't use EFS until it is linked to the company in the portal.